Every month, a logistics analyst presses a button in his Excel workbook that runs scripts a former colleague wrote, and the workbook reshapes the shipment data and lays out pages for printing. He wonders whether he can move the whole thing into the spreadsheet inside Claude.

Claude Sheets, in beta on Pro, Max, Ultra, Team, and Enterprise plans, can import from Excel, but it doesn't support five Excel features: macros, VBA, Power Query, DAX, and print layout. A workbook that depends on those has to stay in Excel.

Claude for Excel is the fit here, because it brings Claude to the files he already keeps in that app. Claude Sheets suits other work of his, such as a tracker or plan that the team updates together using formulas. It includes over 250 functions and exports to .xlsx.